During code review for a podcast transcript summarizer, a teammate notices that the service builds a bare `httpx2.AsyncClient` just to add a proxy, then passes it to the Anthropic Python SDK. She asks whether the SDK's usual timeouts still apply to those calls to Claude.

To make sure they do, the SDK supplies its own classes for customizing the HTTP client. `DefaultHttpxClient` replaces a raw `httpx2.Client` in synchronous code, and `DefaultAsyncHttpxClient` replaces a raw `httpx2.AsyncClient` in asynchronous code. Both preserve the SDK's default configuration, such as timeouts and connection limits. The summarizer is async, so it switches to `DefaultAsyncHttpxClient` as its `http_client` value. A synchronous script in the same repository would look like this:

```python
from anthropic import Anthropic, DefaultHttpxClient

client = Anthropic(
    http_client=DefaultHttpxClient(proxy="http://my.test.proxy.example.com"),
)
```